The 8D, a structured problem-solving report organized in numbered disciplines, is the record of corrective action in the `supplier-escape-to-alternate-source` chain of Anthropic's Claude for Manufacturing plugin. Recording it is step 3 of the chain's four steps, coming after root cause has been established against the supplier. Within the 8D, D7 addresses the system-level change.